Pressure to go faster should not lead an agent to remove files unseen or skip permission steps. For that reason, when Claude Opus 5.6 is told to speed up its commands, it is also told to inspect anything it did not create before deleting it, and to ask the user first if the contents include something the user never mentioned. Authorization requests continue wherever they normally would, and the model keeps working if the user asked for that. These safeguards are written into the slow-command reminder, delivered as a system message.